**Three ways in from the claude.com Contact sales page**

The Contact sales page on claude.com sets out three routes for someone who wants to buy from Anthropic, and which one fits depends on how large the need is and how soon the customer wants to begin.

The first route is the sales team itself. Anthropic says its sales team can provide resources for custom support with the Claude API, and also for large, complex deployments. A customer in either position is pointed toward a conversation with sales.

The second route is for someone who does not want to wait for that conversation. The page offers self-serve plans as the alternative for customers who want to get started now.

The third route is offered as a way to skip the wait. Under the heading "Skip the wait," the page invites visitors to chat with a buying agent. The claim attached to this option is that a customer can get started in minutes. The button for it reads "Chat now."

Read together, the three routes divide along one line: custom support and large, complex deployments go to the sales team, while customers who want to begin right away have two faster choices, the self-serve plans or the buying agent chat.